**How can I tell whether my key is able to read activity events?**

*I was handed an existing key and asked to pull org-wide activity from the Compliance API. What should I look for?*

Look for the `read:compliance_activities` scope. Any key that holds it can query the Activity Feed, the Compliance API's organization-wide activity events:

```
GET /v1/compliance/activities
```

For a Compliance Access Key (`sk-ant-api01-...`), the **Scopes** column in the **Keys** section of the API settings page in claude.ai lists what it carries. A Console Admin API key (`sk-ant-admin01-...`) has no selectable scopes, and its scopes depend on when it was created. Analytics API keys and Claude API keys (`sk-ant-api03-...`) don't work with the Compliance API. A call beyond a key's scopes returns a 403 naming the scopes it has.